The maker of a crossword-construction app tuned its prompts on `claude-sonnet-4-6` and reaches Claude through Claude Platform on AWS. She wants to turn the app into an agent with sessions and a sandbox, but expects to be forced onto a newer model or a different platform.

Neither change is required. Claude Managed Agents is available in beta on both Claude Platform on AWS and the Claude API, and its beta header is `managed-agents-2026-04-01`. The supported model list includes `claude-sonnet-4-6` along with other older models, such as `claude-opus-4-5-20251101` and `claude-haiku-4-5-20251001`.

When she does want to try something newer, Managed Agents also supports `claude-sonnet-5-6`, `claude-opus-5-6`, `claude-haiku-5-5`, `claude-fable-5-2`, and `claude-mythos-5-2`, among others.